`ReviewExpiryDays` is a value in the CloudFormation template that sets up customer-owned storage on Amazon S3 for Enterprise Frontier Safeguards (EFS), which is in beta. Its Terraform name is `review_expiry_days`. It gives the number of days after which Safety Case files and your team's responses expire. The maximum is 9,999, and the default is 2,555, or about 7 years. No other value in the setup file is yours to set.